`sources.reply_mode.slack_grid_channel` is a nested schema of `anthropic_beta_claude_tag_slack_workspace`, the resource in the beta Anthropic Terraform provider for a Slack workspace connected directly or through Slack Enterprise Grid. Its read-only `slack` attribute holds Slack's own identifiers for the channel under another workspace. Two read-only Strings are inside. `channel_id` is Slack's identifier for the channel and starts with `C` or `G`, as in `C0456EFGH`. `workspace_id` is Slack's identifier for the workspace the channel is in and starts with `T`, as in `T0123ABCD`.